Scoring the quality of a coding plan needed tooling that one code review company didn't yet have, even though its evaluation of code review was already mature. The team began by inspecting results manually and tuning examples by hand, and went on to assemble a library of LLM judges (language models acting as graders) that rated specific dimensions of plan quality. The result was CodeRabbit's eval harness for planning output, described by Anthropic on May 27, 2026.